Claude Mythos models are covered by the prompting guides of their Claude Fable counterparts. The pairing follows the version number:

- Claude Mythos 5.2 uses "Prompting Claude Fable 5.2."
- Claude Mythos 5.1 uses "Prompting Claude Fable 5.1."
- Claude Mythos 5 uses "Prompting Claude Fable 5."

Anthropic recommends reading the guide for your model before the general prompting techniques, so for a Mythos model that first read carries the Fable name.